A birdwatching app needs an agent that reads current sighting reports from public web pages, and the job description says so outright. The developer copied a TypeScript starter definition in which both web tools are disabled.

In Claude Managed Agents (beta), the `agent_toolset_20260401` toolset has two layers. `default_config` holds the default `enabled` and `permission_policy` settings, and each entry in `configs` switches a named tool on or off. Since this job needs the web, he changes the `tools` value passed to `client.beta.agents.create`:

```typescript
tools: [
  {
    type: "agent_toolset_20260401",
    default_config: { enabled: true, permission_policy: { type: "auto" } },
    configs: [
      { name: "web_fetch", enabled: true },
      { name: "web_search", enabled: true },
    ],
  },
],
```

Setting `web_fetch` and `web_search` to `enabled: true` is right only when the job as described needs the web. The app's other agent, a general-purpose helper for open-ended requests, keeps both at `enabled: false`.